**Planning capacity here: we have a 650 MB dataset and a few teams that would each upload their own files to Claude. Will we hit a wall?**

The 650 MB dataset won't go in as a single upload, because the Files API accepts at most 500 MB for each file. You would have to break it into smaller files or shrink it below that size.

The second limit is total storage, which is 1 TB for each organization. That cap is counted per organization, so teams within the same organization draw from one shared terabyte. Deleting files you no longer need with `DELETE /v1/files/{file_id}` removes them, and files uploaded with an expiration are released from the storage quota once they expire.